`deletion_policy = ABANDON` is set on the Private Services Access peering in the Claude Gateway Terraform (Cloud Run) example of anthropics/claude-code. The peering is shared by every private-IP service on the VPC, so it is never torn down automatically. As a result, `terraform destroy` stops at the VPC network. After the Cloud SQL instance is gone, the user deletes the peering by hand and destroys again:

```bash
gcloud services vpc-peerings delete --service=servicenetworking.googleapis.com \
  --network=cc-gateway-vpc --project=<project>
terraform destroy
```